An engineer on a travel-planning app wants to enable a "Save itinerary" button only when Claude's streamed answer has fully arrived. His log for one reply ends with `content_block_stop`, and he wonders whether that is the signal to use.

It is not. In a streamed Messages API reply, `content_block_stop` closes only one content block, a unit that holds one kind of content such as text. Another block may follow, and the `message_delta` events are still to come. The last event is `message_stop`, and once it arrives the app has everything Claude sent.

One caution applies. A reply that reaches the `max_tokens` limit in the request also ends with `message_stop`, although it is incomplete. So `message_stop` tells him the stream is over, and the reply's `stop_reason` tells him why Claude stopped writing.